The Configuration reference page for MCP tunnels in Claude Enterprise documents two things: the tunnel's proxy settings and its chart values. An MCP tunnel serves MCP servers to Claude through a tunnel stack that runs on a cluster or host, where each route maps a name to a server's internal URL. Every route shares the proxy settings, examples of which are `upstream.tls.include_system_cas`, `upstream.tls.ca_file` and `upstream.allowed_ips`. Deployments that use Helm, Argo CD or `kubectl apply` keep their routes in the chart values, under `gateway.config.routes`.